To keep things tidy, an engineer on a job-board assistant named her deployment role `anthropic-efs-deployer`. The bucket that she created for Claude safety data now refuses that role.

The name is the cause. The setup file for customer-owned storage in Enterprise Frontier Safeguards (EFS), a Claude Platform beta, writes a bucket policy that rejects every IAM role whose name begins with `anthropic-efs-`, apart from the roles of that setup. Leave the string out of your own roles' names and paths, and that includes the role that deploys the file.

The same policy does three other things. It denies permanent deletion of object versions under `slab/`, it turns away requests made without TLS, and it allows Amazon S3 to deliver the inventory reports.